**The `flag`, `policy` and `plugin` layers in Claude Code mods**

`flag`, `policy` and `plugin` are three of the `source` names found in `e.layers`, the array of `{ source, settings }` objects passed to a Claude Code mod's `settings.read` hook on v2.1.304 or later. The `flag` layer holds settings passed with `--settings`. The `policy` layer holds managed settings. The `plugin` layer holds settings supplied by enabled plugins, and it differs from the others in one way: it is only a layer name, so it can't be given as a `source` to `$.settings.read`.